**Testing an MCP server you would not trust with your secrets**

Whether an untrusted server needs process isolation under version 2 of the MCP Inspector depends on its transport. Servers reached over HTTP or SSE execute nothing on your machine, so none is required. A stdio server is launched as your user and can get at the tokens and other secrets the Inspector stores, so either trust it with them or confine it. To confine it, wrap its command in a container, for instance by configuring this as the stdio command:

```
docker run -i --rm --network none <image>
```